**What skills do I actually get if I add Seasonal Planner for Etsy to Claude?**

Five skills are included in Seasonal Planner for Etsy, a Claude marketplace plugin for Etsy sellers, and each handles one part of seasonal listing work:

- `seasonal-calendar` shows which holidays and seasons to prepare for now and next.
- `season-keywords` finds Etsy keywords for a holiday or season that fit a product.
- `season-tag-plan` plans and applies seasonal tags on Etsy listings for one holiday.
- `schedule-season-change` schedules tag changes to reach listings on a chosen day, or shows and cancels what is scheduled.
- `after-season-cleanup` finds listings that still carry holiday tags once the holiday has passed and swaps the tags back.

The plugin also includes the Makebox connector, which connects to `mcp.makebox.ai`.